**Q: Say I'm reading my alts brief and want to see the actual document behind one of the citations. What is Claude supposed to do when I ask?**

When an advisor asks for the source behind a citation that a platform read returned, the /alts-brief skill in Anthropic's Claude for Financial Advisors plugin tells Claude to list `${CLAUDE_PLUGIN_ROOT}/providers/`. If that directory holds a folder named for the platform, Claude is to read every file in it and follow what it says about showing a cited source. This counts as the advisor's request rather than a data read, and it adds nothing to the brief.

With no such folder, or nothing in it about showing a source, Claude is told to say it can't open the source from there and to give the citation and link as the brief carries them.